**Choosing the RTMS callback for audio, text or cleanup**

An AI integration with Zoom RTMS needs a place to receive sound, a place to receive transcript text and a place to release resources. The Zoom plugin's examples give each job its own method on the `@zoom/rtms` client. Closing a transcriber or stopping a summary timer belongs in `client.onLeave(...)`. Transcript data arrives through `client.onTranscriptData`, and audio buffers arrive through `client.onAudioData`, each with a buffer, a timestamp and metadata.

```javascript
client.onAudioData((buffer, timestamp, metadata) => {
  transcriber.sendAudio(buffer);   // transcriber: AssemblyAI real-time service
});
client.onLeave(() => {
  transcriber.close();
});
```